Seo Pop, a plugin in the Claude marketplace for SEO (search engine optimization) and AI search, includes two components. The first is a connector that is itself named Seo Pop and connects to seopop.io. The second is a skill named `seo-pop`, written in lowercase with a hyphen. Both appear on the plugin's page under "What’s included".